**`storage_verification_failed` during an attach**

`storage_verification_failed` in `error.details.error_code` is one way a Claude Admin API attach of an Enterprise Frontier Safeguards (EFS, beta) Google Cloud Storage bucket fails. Follow `error.details.failed_checks`, and contact your Anthropic account team before registering another bucket. Another code, `storage_not_attachable`, means that the bucket isn't activated or that `external_storage_id` names no External Storage in your organization. Activate the bucket or correct the ID, then resend; if the `message` gives another reason, contact the account team. A request failing with either code changes nothing unless its `message` lists saved changes.